"How do I sign in from the terminal?" asks Tomás, a freelance developer whose recipe-search Model Context Protocol (MCP) server is ready to publish under his own GitHub username.

GitHub authentication for the official MCP Registry (currently in preview) is an OAuth flow that the `mcp-publisher` CLI tool starts. Tomás moves into his server project directory and runs:

```bash
mcp-publisher login github
```

The tool prints a link, https://github.com/login/device, and a code such as `ABCD-1234`, then waits for authorization. He visits the link, follows the prompts, enters the code from his terminal and authorizes the application. Back in the terminal he should see:

```text
Successfully authenticated!
✓ Successfully logged in
```

This interactive login grants his personal namespace, `io.github.<your-username>/*`. It cannot currently publish to an organization namespace.